The PR Review Toolkit plugin in Anthropic's `claude-plugins-official` repository supports a comprehensive pull request review through a single request that names several aspects. According to its README, a request like the following triggers all relevant agents, each analyzing a different aspect of the PR:

```
"I'm ready to create this PR. Please:
1. Review test coverage
2. Check for silent failures
3. Verify code comments are accurate
4. Review any new types
5. General code review"
```